# Code review: finding the oldest external key on Claude Platform on AWS

A teammate submitted a shell script meant to print the first external key config that the organization ever created. It calls the beta List External Keys endpoint of the Claude API through Claude Platform on AWS.

```bash
curl "https://aws-external-anthropic.$AWS_REGION.api.aws/v1/organizations/external_keys?limit=250&page=1" \
    -H 'anthropic-version: 2026-10-21' \
    --aws-sigv4 "aws:amz:$AWS_REGION:aws-external-anthropic" \
    --user "$AWS_ACCESS_KEY_ID:$AWS_SECRET_ACCESS_KEY" \
    -H "x-amz-security-token: $AWS_SESSION_TOKEN" \
    -H "anthropic-workspace-id: $ANTHROPIC_AWS_WORKSPACE_ID" \
  | jq '.data[0]'
```

**Approved: authentication.** The regional host, the AWS SigV4 signing string ending in `aws-external-anthropic`, the access key pair in `--user`, the `x-amz-security-token` header and the `anthropic-workspace-id` header all match the documented request for Claude Platform on AWS.

**Change requested: `limit=250`.** The page size tops out at 100. Its minimum is 1, and leaving it off gives 20. Use `limit=100`.

**Change requested: `page=1`.** The `page` parameter takes an opaque cursor, not a page number. Its value must come from the `next_page` member of an earlier response, so the first request should omit it.

**Change requested: `.data[0]`.** The listing runs from newest to oldest by creation time, which makes the first element the latest config. The oldest one is the last element of the final page.

The corrected first request is:

```bash
curl "https://aws-external-anthropic.$AWS_REGION.api.aws/v1/organizations/external_keys?limit=100" \
    -H 'anthropic-version: 2026-10-21' \
    --aws-sigv4 "aws:amz:$AWS_REGION:aws-external-anthropic" \
    --user "$AWS_ACCESS_KEY_ID:$AWS_SECRET_ACCESS_KEY" \
    -H "x-amz-security-token: $AWS_SESSION_TOKEN" \
    -H "anthropic-workspace-id: $ANTHROPIC_AWS_WORKSPACE_ID"
```

After that, the script should add `page=` with each returned cursor until `next_page` is null, then print the last entry of `data`.